Claude Tag lets anyone in a Slack channel tag `@Claude` into a thread and assign it a task. Admins configure the access that `@Claude` has as the organization's shared identity, but assigning work is open to every person in the channel. Claude Tag is the Slack integration that provides this, and it is available on Team and Enterprise plans.